A developer has inherited an email-triage service whose settings contain `claude-haiku-4-5-20251001`. The eight digits look to him like a leftover build number, and he considers deleting them during a cleanup.

Those digits are the snapshot date, and they are part of the model ID. On the Claude API, models from before the Claude 4.6 generation are named in this format:

```text
claude-{name}-{major}-{minor}-{YYYYMMDD}
```

His string reads as name `haiku`, major version `4`, minor version `5` and snapshot date `20251001`. It identifies a pinned version of Claude Haiku 4.5 that stays constant for the lifetime of the ID.

Deleting the date would leave `claude-haiku-4-5`, an alias that points to the most recent dated snapshot and lacks that guarantee. To stay pinned, he leaves the date in. IDs without dates are the standard only from the 4.6 generation onward.